**Questions and answers: look-alike operations in the Zoom Accounts API**

The answers below draw on the Accounts reference in the Zoom plugin for Claude.

**Are `/metrics/zoomrooms/issues` and `/metrics/issues/zoomrooms` the same endpoint?**
No. The first returns the top 25 issues of Zoom Rooms (`dashboardZoomRoomIssue`), and the second returns the top 25 Zoom Rooms with issues (`dashboardIssueZoomRoom`). Adding a room ID to the second, as in `/metrics/issues/zoomrooms/{zoomroomId}`, gets issues of Zoom Rooms by that ID. The plain list of rooms is `GET /metrics/zoomrooms`, and `GET /metrics/zoomrooms/{zoomroomId}` supplies room details.

**Does one call return both managed and trusted domains?**
The reference lists them as two operations. Managed domains come from `GET /accounts/{accountId}/managed_domains` (`accountManagedDomain`), and trusted domains come from `GET /accounts/{accountId}/trusted_domains` (`accountTrustedDomain`).

**Which method changes the account owner?**
That update uses `PUT`, not `PATCH`. The request is `PUT /accounts/{accountId}/owner`, and the operation ID is `UpdateTheAccountOwner`.

**Do uploading and deleting virtual background files use different paths?**
They share the path `/accounts/{accountId}/settings/virtual_backgrounds`, and the method tells them apart. `POST` uploads files (`uploadVB`), while `DELETE` deletes them (`delVB`).

**Can the scopes for one operation be assumed for a similar one?**
The reference advises looking them up instead. It notes that scope names are defined per operation and frequently use granular scope names, so the exact scopes should be checked on the Zoom API Hub operation page before implementation.